**Q: I was hoping to watch Claude reason through each candidate diagnosis code while it searches. Why does the icd10-cm-skill keep it so quiet?**

The silence is deliberate. In Anthropic's anthropics/healthcare repository, the icd10-cm-skill tells Claude to work through Steps 1–3 (choosing the conditions for the claim, setting specificity and looking up codes) using tool calls only. It forbids explanatory text between searches, running commentary and candidate-by-candidate analysis in prose. The reason it gives is that the reply is consumed by a claims pipeline that reads every code string in it. For that reason the only prose Claude should produce is the final answer itself, and the only code strings in that answer are the claim.